**Bedrock is Bedrock, right? I assumed that the models with Claude's safety-classifier refusals were identical whether or not I use bedrock-runtime.**

They aren't identical. Classifier refusals, the Messages API responses with `stop_reason` set to `refusal` after a safety check declines a request, have a different model list on each of the two platforms.

Four models appear only for Amazon Bedrock (bedrock-runtime): Claude Fable 5.2, Claude Mythos 5.2, Claude Opus 5.6 and Claude Sonnet 5.6. One model goes the other way: Claude Mythos 5 appears only for Amazon Bedrock.

The remaining seven are common to both: Claude Fable 5.1, Claude Mythos 5.1, Claude Fable 5, Claude Opus 5.5, Claude Opus 5, Claude Sonnet 5.5 and Claude Haiku 5.5. That makes 11 models on bedrock-runtime and eight on Amazon Bedrock.